A finding is what risk detection in self-hosted Claude Managed Agents reports after Claude Haiku 5.5 reviews an agent's session for risky behavior. Every finding has three parts: what the agent did, the evidence, and a recommended fix. Since the fix comes with the report, risk detection is a good fit for teams that want to know how to resolve a risk, not only that one exists.